**Huh, one install on the Claude Enterprise MCP tunnel we used by mistake prints exactly the same CA fingerprint as the install I just repaired. What does that change?**

It means the certificate authority (CA) stays on that wrong tunnel. Revoking it would make the matching install's requests fail immediately, and they would keep failing until an Owner added the CA again or it was replaced. Have an Owner revoke only the tokens that your install and its added hosts used there, sparing any token that one of that tunnel's installs still uses.

Had no install on the wrong tunnel printed your fingerprint, stopped installs included, the Owner would also revoke the CA with your install's fingerprint on that tunnel's page.